**Local sessions in the Compliance API**

In the Compliance API, which offers session endpoints only to Claude Enterprise organizations, a local session is a conversation with Claude that runs on a user's machine while the user is signed in with a Claude Enterprise account. Six products produce them:

- Cowork in Claude Desktop (`product_surface` value `cowork`)
- Claude Code in the terminal, Claude Desktop, or an IDE extension (`claude_code`)
- The Claude Science desktop app (`claude_science`)
- Claude for Microsoft 365 in Excel, PowerPoint, Word, and Outlook (values starting with `office_agents`)
- The add-ins for Google Docs, Google Sheets, and Google Slides (also starting with `office_agents`)
- The classic side panel and scheduled shortcuts of Claude in Chrome (`claude_in_chrome`)

Coverage is stable for Cowork, Claude Code, and Claude for Microsoft 365, and in beta for the others. Local session IDs begin with `clls_`. Remote sessions, the separate family for sessions in the cloud, have IDs beginning with `cse_` and the surfaces `cowork_remote`, `claude_tag`, and `claude_projects`.

Despite the name, capture happens on the server. Anthropic records the conversation as its requests arrive at the Claude API, installs nothing on the device, and collects only what the client already sends. A transcript therefore shows what Claude was asked and what it returned. A local file that the session never sent does not appear in it.

Three endpoints expose the data, and each needs the `read:compliance_user_data` scope:

| Request | Returns |
| --- | --- |
| `GET /v1/compliance/apps/sessions/local` | Session metadata, as a list |
| `GET /v1/compliance/apps/sessions/local/{session_id}` | One session's metadata |
| `GET /v1/compliance/apps/sessions/local/{session_id}/messages` | One session's transcript |

Anthropic holds local sessions for 6 years unless the organization has set a finite custom conversation retention period, which then applies. Organizations with HIPAA readiness enabled get 30 days. Remote sessions have no default period.